A platform engineer is staring at her Claude Code settings, trying to describe her working environment for auto mode by hand. She would prefer a first draft based on what she actually does in the project.

The Claude Code command `/auto-mode-setup` writes that draft. It drafts `autoMode.environment` entries from the project and recent sessions. She then reviews the draft and saves it to her user settings.

```
/auto-mode-setup
```

The minimum version depends on the plan and platform:

- A Pro, Max, Ultra, or Team plan requires Claude Code v2.1.228 or later, or v2.1.233 or later on native Windows.
- An Enterprise plan or a Claude Console API key requires v2.1.283 or later.

Her company is on an Enterprise plan, so v2.1.228 is not enough for her and she needs at least v2.1.283. If the command returns "Unknown command", her version is worth comparing against these minimums.